An operation on an organization's attestation for a security control counts as an operation on a managed entity in the Open Cybersecurity Schema Framework (OCSF) 1.6.0. The class that reports such operations is Entity Management, which has `class_uid` `3004` and sits in the Identity & Access Management category, `category_uid` `3`. In the Anthropic Compliance API, the Security posture activity that receives these two constants is `org_security_control_attestation_updated`.